**Q: My cleanup job might hit the archive call twice for the same memory store if it retries. Will the second call change anything?**

It won't. When you call the Claude API's beta endpoint `POST /v1/memory_stores/{memory_store_id}/archive` on a memory store that has already been archived, the API returns the store unchanged. A retry in your job therefore leaves the store exactly as the first call left it.

The call that deserves care is the first one, since archiving a memory store (a named, workspace-scoped container for agent memories) is permanent. Repeating the request does not toggle the state or restore the store.